Getting a web application to work inside Zoom's embedded browser as a Zoom App takes two specific settings, one for cookies and one for the Content Security Policy. Cookies require `SameSite=None; Secure`. The policy, often abbreviated CSP, has to permit `frame-ancestors zoom.us *.zoom.us`. Both requirements are recorded in the Zoom Apps architecture reference that ships with the partner-built Zoom plugin in Anthropic's knowledge-work-plugins GitHub repository.